**`anthropic-beta: webhooks-2026-10-07`**

`anthropic-beta: webhooks-2026-10-07` is the header that belongs on every request managing organization webhook endpoints, a beta feature of the Claude API. The SDK and the CLI add it for you. In the Anthropic Python SDK, calls such as `client.beta.organization.webhooks.list()` and `client.beta.organization.webhooks.create()` therefore need no header code:

```python
import anthropic

client = anthropic.Anthropic()

endpoints = client.beta.organization.webhooks.list()
```